Viktor manages a team that compares benchmark runs made with Claude Code. Teammates sometimes change models halfway through, and a reminder in the team chat hasn't stopped it.

Hooks, the handlers that Claude Code runs at lifecycle events, give him two control points. `PreModelSwitch` fires before Claude Code applies a model switch that the user or a client requested, and a hook there can block the switch. `PostModelSwitch` fires after the session's model changes. It also covers changes that Claude Code makes on its own, such as restoring the model when a session is resumed.

Viktor puts his check under `PreModelSwitch` in the `hooks` object of `.claude/settings.json`. His log goes under `PostModelSwitch`, so that it includes the automatic changes:

```json
{
  "hooks": {
    "PostModelSwitch": [
      { "hooks": [{ "type": "command", "command": "jq -c . >> ~/model-changes.log" }] }
    ]
  }
}
```